**Filling in the names on a certificate request for a tunnel proxy**

You are about to issue `tls.crt` for a Claude Enterprise MCP tunnel and must decide which names it carries. Suppose that the tunnel's page shows `abc123.tunnel.anthropic.com` and that you route to one server under the name `docs`. Listing `docs.abc123.tunnel.anthropic.com` covers it, and a stack with more routes lists the hostname of every one. A single entry, `*.abc123.tunnel.anthropic.com`, is the other accepted choice, written in general form as `*.<your-tunnel-domain>`. This decision is part of the "Your own server certificate" option.